A paint manufacturer's lab assistant simulates how a coating cures. Claude has started the simulation and asked to pause until there's news. When the simulation ends, the developer isn't sure whether the reply to the pause and the simulation output need one message or two.

One message does it. With async tools on the Claude API, a late result (output for a call first answered as running) goes in the `user` message that answers the calls in Claude's last response. Here that call, `toolu_02`, is to the `wait` tool, and `A result arrived.` is Anthropic's recommended answer:

```json
{
  "role": "user",
  "content": [
    { "type": "tool_result", "tool_use_id": "toolu_02", "content": "A result arrived." },
    { "type": "tool_result", "tool_use_id": "toolu_01", "content": "Job 12: full cure at 41 minutes" }
  ]
}
```

A response containing a server tool call or an MCP connector call with no result yet is a separate case with its own handling.